# Release checklist: sending production traffic to Claude Platform on AWS

Use this list before pointing a service that calls the first-party Claude API at a new Claude Platform on AWS organization.

- [ ] **Workspace ID recorded.** After organization setup, the AWS Console prompts you to create a workspace. Its ID is `wrkspc_` plus an alphanumeric identifier, listed under **Workspaces** on the AWS Console service page (alongside **Home**, **API keys**, and **Quickstart**) and in the Claude Console.
- [ ] **Base URL changed.** The host has the form `aws-external-anthropic.{region}.api.aws`. Paths remain `/v1/{endpoint}`.
- [ ] **Workspace header added.** Inference and resource requests carry `anthropic-workspace-id`.
- [ ] **Credentials replaced.** The service uses AWS credentials or an API key generated in the AWS Console. The Claude Console is not where these keys are made.
- [ ] **SDK client swapped.** The Anthropic SDK has its own client class for this platform, in beta. In TypeScript it is `AnthropicAws`, and in Ruby it is `Anthropic::AWSClient`.
- [ ] **Payload code left alone.** Request and response shapes match the first-party Claude API.
- [ ] **Feature differences reviewed.** Some platform features differ from the first-party API.
- [ ] **Team access granted in AWS IAM.** Organization membership is managed there rather than in the Claude Console.
- [ ] **Rate limits checked against expected load.** New organizations are placed on the Start tier. If that is too low for the traffic you plan to move, request higher limits in the Claude Console before shifting it.